A struct literal for a type in the `anthropic` crate, the beta Claude API Rust SDK, is rejected by the compiler. For a type that has several required fields, start with `builder()` and finish with `build()`. For an optional field, call the method named after it: a system prompt, for instance, goes onto message request params with `params.system("Be brief.")`.